A logistics company built a freight-quoting assistant against Anthropic's hosted agent service. Now the infrastructure team has the agent server running on company machines, and the developer who owns the assistant expects to rewrite the client layer for a new protocol.

That rewrite isn't needed. A self-hosted Claude Managed Agents server offers the API that the hosted Managed Agents service offers, and code reaches it through the same three routes: the official SDK, cURL, or the `ant` CLI. Exactly two settings differ:

| Setting | Value for a self-hosted server |
| --- | --- |
| Base URL | The address of your own server |
| API key | The server API key, in place of a Claude API key |

The developer asks whoever runs the server for its address and how to authenticate, then swaps those two values in the assistant's configuration.